The signed enterprise binary of Claude Code came out of direct collaboration between Anthropic and Scott MacVicar, who runs Stripe's developer infrastructure group. Producing it took two to three months of testing and iteration, according to Anthropic's customer case study of Stripe. Because the binary bypassed the npm dependency chain, which had been the security concern, Stripe could deploy it safely across the organization.